**Two changes close together, and when to escalate**

Changes to a control made at nearly the same moment have no guaranteed storage order, so the Security posture endpoint may show an attestation older than your newest activity, which is harmless. Without that neighboring activity, a later `cleared`, `attested`, `changed`, or `renewed` activity is unexplained. So is an `in_force` attestation whose `attested_at` equals `created_at` while `status` fails to pair. Once the next run that reads the organization repeats either one, report it to Anthropic support one time. These are rows 12 to 14 of the Compliance API daily check.